**Design note: role-aware message handling in the Anthropic TypeScript SDK v1**

*Context.* Our chat service is moving to `@anthropic-ai/sdk` 1.0.0, which sends Claude API version `2026-10-21`. One helper copies a message of any role and swaps in new content blocks.

*What changed.* `MessageParam` used to be one interface. It is now `UserMessageParam | AssistantMessageParam | SystemMessageParam`. On the beta side, `BetaMessageParam` is the union of `BetaUserMessageParam`, `BetaAssistantMessageParam` and `BetaSystemMessageParam`. The split touches types only: the SDK's requests keep the same fields and values, and a literal that names its role, like `{ role: "user", content: "Hello, Claude" }`, type-checks as it always did. Most of our call sites need no edit.

*The odd member.* The system type is different from the user and assistant types. Its `content` accepts a string or text blocks, and in `beta` also `tool_addition` and `tool_removal` blocks. An image block in a system message fails to compile. In `beta`, the system type alone has `clear_at` and `output_config`, and its `content` is optional.

*Decision.* Any function that takes a message of unknown role tests `role` before it replaces or adds content blocks, and before it reads `clear_at` or `output_config`. The helper becomes:

```typescript
// Before
const copy: Anthropic.MessageParam = { ...message, content: blocks };

// After
const copy: Anthropic.MessageParam =
  message.role === "system" ? message : { ...message, content: blocks };
```

System messages pass through as they are, and the other two roles receive the new blocks.

*Consequence for beta code.* Because of the optional system `content`, the `content` of a `BetaMessageParam` may be `undefined`. Code that maps over blocks guards against that:

```typescript
const types = Array.isArray(message.content) ? message.content.map((block) => block.type) : [];
```